**Workspaces** and **Span content** together scope a Claude OpenTelemetry destination, the configuration that sends Claude API spans to an observability platform. **Workspaces** determines which workspaces' spans the destination receives, and it offers **All**, **Selected**, or **All except**. **Span content**, located in the **Traces** section of the Console form, sets the content mode, with a choice between **Metadata only** and **Full content**.